**Weighing attribution evidence in the Common Room roi-attribution skill**

Attribution links a sales rep's action to a later deal, and some links are firmer than others. The roi-attribution skill in the partner-built Common Room plugin instructs Claude to grade them openly.

Its domain-matching method, path A, yields account-level attribution. An opportunity marked "sourced" followed a successful sourced action on the same company domain within the agreed lookback, and one marked "influenced" had some action before close. Either way the rep worked the company, which does not prove the deal came from the contacts involved. When a contact the rep acted on (identified by `recordId`) turns up on the opportunity, the match becomes contact-level, the strongest evidence path A can give.

Some matches are weaker than the default. The company `domain` is preferred, and the domain of `contactEmail` is a fallback only when `domain` is null. The skill labels fallback matches weak because a job changer's email is often from the previous employer. Free-mail domains are dropped.

Timing can mislead as well. Opportunities that share a created timestamp to the second indicate a bulk import or migration, which makes "created after the action" weak evidence for them. Opportunities with $0 or blank amounts are reported apart from the rest.

These limits reach the reader through the report's coverage note. It lists the path, the slice and its exclusions, the actions counted (successful only), $0 amounts, bulk-created opportunities, test records and domain caveats: multiple domains per company, subsidiaries, job changers and unmatched rows. No control group exists, so a question about whether a play is worth running gets a judgement of thin or strong evidence, plus what would firm it up, in place of a yes or no.